Ending a Zoom Video SDK session for all attendees is reserved for the host or a co-host. A participant who tries the same thing removes only themselves from the session. The call involved, as the Zoom plugin for Claude in anthropics/knowledge-work-plugins describes in its Video SDK authorization reference, is `client.leave(true)`, and its effect depends on the role of the caller.